One generation step in a marketing content workflow may have to respect brand voice guidelines, SEO constraints, competitive positioning and factual grounding all at once. Staying coherent under that load is what the AirOps team found Claude did reliably, by the account of AirOps CEO Alex Halliday, who named no specific model version. Designing and configuring customers' content workflows is a further use: inside the AirOps platform, Claude's Opus and Sonnet models help with that work.